Two cleanup tickets land in the queue of a karaoke-app developer on the same morning. One says to retire the playlist-curation instructions for a market that has closed. The other says to pull a single bad revision of the lyric-formatting instructions, which are otherwise still in use.

Each set of instructions is a skill, an uploaded package for a Claude Managed Agents agent, and Claude Platform's Skills API has two delete operations with different targets:

```
DELETE /v1/skills/{id}                       Delete Skill
DELETE /v1/skills/{id}/versions/{version}    Delete Version
```

The first ticket calls for Delete Skill, whose path ends at the skill ID. The second calls for Delete Version, whose path goes on to name one version of that skill. The method is the same in both, so the length of the path decides whether the skill or one version is the target.